The `fallbacks` field, which configures server-side fallback models, follows an all-or-none rule on a message thread on the Claude API. Message threads are a beta feature (header `message-threads-2026-08-12`) that stores a Messages API conversation on the server. Send `fallbacks` on every request of the thread or on none of them. Its value may differ from one request to the next, but adding the field or dropping it returns a 400 with the code `thread_fingerprint_mismatch`.